**Google Merchant Center by Markifact: an overview**

Google Merchant Center by Markifact is a plugin in the Claude marketplace. Its purpose is to let a user fix, manage and report on Google Merchant Center from within Claude.

Markifact's listing describes the work of its Google Merchant Center MCP (Model Context Protocol) integration in three parts. The first is finding products that have been disapproved. The second is making updates to products, promotions and shipping. The third is reporting, which covers product performance, price benchmarks and best sellers. On changes, the listing is explicit: "Every change waits for your approval."

Two kinds of component make up the plugin. One is a connector named Markifact, which connects to api.markifact.com. The other is a set of seven skills, each written for a particular kind of task:

- `getting-started`
- `google-merchant-center`
- `google-merchant-center-audit`
- `google-merchant-center-disapprovals`
- `google-merchant-center-products`
- `google-merchant-center-promotions-shipping`
- `google-merchant-center-reports`

Six of the seven names begin with `google-merchant-center`. The exception, `getting-started`, concerns the Markifact plugin itself. It is intended for onboarding or for guidance on the plugin's workflow, and it teaches three things: how to discover and run marketing operations, how to select connections and accounts, and how to work with files.